A startup sells bid-preparation software to construction firms, some of which compete for the same jobs. All customers' drawings currently go into one workspace, and the developer keeps them apart by prefixing each filename with the firm's name.

For files stored through the Claude Files API, the isolation boundary is the workspace. Any API key with access to a workspace can access any file in it, whatever the file is called. A multitenant application should create a separate workspace for each tenant, which gives that tenant's data hard isolation from every other tenant. Here each construction firm gets its own workspace, reached only with keys scoped to it.

An organization can have up to 1,000 workspaces by default, and the account team is the contact for more. On Claude Platform on AWS or Claude Models on Google Cloud (Anthropic managed), the cloud provider's IAM controls workspace access.